**Guide: what n8n's AI Workflow Builder offers each kind of user**

n8n combines a visual builder with custom code so that technical teams can build, orchestrate and deploy reliable AI workflows and agents. A Claude customer case study lists it as a medium-sized EMEA software company on the Claude Platform, with more than 170,000 GitHub stars (top 50 projects of all time) and customers from solo founders to Fortune 100 companies. Its AI Workflow Builder, a chat tool powered by Claude, serves that range of users in different ways, according to the case study.

**If you are an experienced n8n user,** the gain is speed. The first generation of a workflow typically takes three minutes, where a manual build usually takes 10-30 minutes. Roughly 80% of the target workflow arrives without manual assembly, and the final refinements remain with you.

**If you are new to n8n,** the gain is a starting point. The platform has thousands of templates, yet many users come with unique use cases that those templates don't cover. Ophir Prusak, from n8n's Product Marketing team, said the builder helps first-time users past the mental hump of "I don't know what I don't know."

**If a workflow has broken,** the same interface helps with debugging. You describe the problem and get help fixing it, so documentation and community forums are no longer the only recourse.

**If the workflow is complex,** n8n has reported one internal example. The builder assembled a complex workflow for tracking engineering progress and used multiple form nodes correctly on the first attempt. JP van Oosten, Engineering Manager of n8n's AI team, credited the team's ongoing work on optimizing prompts for specific node types.